You have created a bucket for Enterprise Frontier Safeguards (EFS, in beta) and want a workspace to use it. The workspace's choices are **Sealed Safety Data storage**, for the Safety data bucket holding encrypted data, and **Safety Case and Transcript storage**, for the Case bucket holding items your team can read. First, open the Claude Console's Data retention page and connect the bucket under **Storage destinations**, which turns it into a storage destination.